Salesforce is among the connectors that were already available in Claude when Anthropic announced Claude for Financial Advisors. A quote in that announcement said that connecting Salesforce to Claude lets the relationships firms have built on the platform "travel with the advisor, within the permissions and controls they already have in place." The quote also said advisors do their best work with the full picture of a client in front of them.